**`credential_host_not_allowed` (Claude Tag API)**

`credential_host_not_allowed` is a status `400` error that the Claude Tag API (beta, Claude Enterprise organizations only) returns on a request to change a Bundle's credentials. The request covers a host that no credential can reach, such as one of Anthropic's own. The message starts with the field concerned:

```text
{allowed_hosts or auth.token_endpoint}: includes a host that no credential may reach
```

Drop the host to fix the request.